**Delaying each new line for a screen reader**

From v2.1.287 onward, Claude Code in screen reader mode writes new and changed lines with no delay, whereas earlier versions paused 50 milliseconds first by default. If you want a pause before each such line, you can choose one of up to five seconds (`5000` milliseconds); longer values are cut to that limit. The setting lives in the environment variable `CLAUDE_AX_PREPARK_MS`, which needs at least v2.1.233 and has no effect when placed in project or local settings.

```bash
export CLAUDE_AX_PREPARK_MS="200"
```